**Could another Anthropic access program we've joined clash with EFS?** *Different teams here enrolled in different things, and I've lost track of what is compatible.*

It could. Enterprise Frontier Safeguards (EFS, in beta) can't be combined with some Anthropic access programs. The Cyber Verification Program is compatible, so an organization can use it alongside EFS.

For the rest, gather the list of programs that your organizations use and give it to your Anthropic account team or to Anthropic support. Cover all of your organizations in that list, including the one where you plan to set up EFS on Claude Models on Google Cloud (Anthropic managed).